When a Slack channel includes a Slack guest, Claude Tag is off there by default. An admin who wants it to work in such a channel has two options to pick from, `Channel only` and `Full access`, and should know that with either one the guests can read whatever Claude Tag posts. The choice is made on the scope (the organization-wide Slack page, the workspace or the channel) in the setting named `How should Claude work in channels with guests`.